PowerShell users setting up an Enterprise Frontier Safeguards (EFS) S3 bucket for Claude set the region once as an environment variable, substituting their own for us-east-1, and continue lines with backticks:

```powershell
$env:AWS_REGION = "us-east-1"
terraform init
terraform apply -var "bucket_name=<bucket name>" `
  -var "organization_id=<organization id>" -var "region=us-east-1"
```

The bash and zsh form instead prefixes the apply with `AWS_REGION=us-east-1` and uses backslashes. In any shell, the ID that Anthropic uses for your organization, copied exactly and not confused with your AWS Organizations ID, is the value of `organization_id`.